A fund analyst copies a transaction's hash from her notes, asks Claude about it, and the first lookup comes back empty. She is sure that the transfer happened.

An empty first result is not the end of the search in the `tres-tx-story` skill, part of the TRES Finance plugin for Claude Code. The skill normally queries TRES Finance with the hash as `identifier`. If that returns 0 results, it tells Claude to retry with `identifier_Contains`, using the last 20 characters of the hash. If that attempt is still empty, Claude is told to strip the `0x` prefix and retry. The skill gives the reason for the last step: hashes on some chains may be stored without the `0x` prefix. The order is full hash first, last 20 characters second, and prefix removed third.